Someone who writes to an organization with a privacy question should get back specific answers grounded in current practices, a pointer to the organization's privacy notice, links to the relevant privacy documentation, and a way to contact the privacy team. Those four items are the key template elements for privacy inquiries as set out by the legal-response skill (`/legal-response`), which Anthropic includes in its Legal Productivity Plugin for in-house legal teams.